A new hire on a logistics company's platform team inherits a configuration that sends trace data to the team's collector. She wants to know which values she can look up about that export without setting them herself.

In the Anthropic Terraform provider, which is in public beta, the `anthropic_beta_telemetry_destination` resource describes an OpenTelemetry destination and exposes six read-only attributes. `id` is the destination's unique ID, in the form `tdst_...`. `created_at` is the time it was created, and `updated_at` is the time of the last change to its configuration or state. `state` says whether it receives deliveries, and `delivery_health` holds the most recent delivery results.

The sixth, `header_names`, lists the names of the registered request headers. She can confirm there that a header such as `authorization` is registered, but she can't read its value, because header values are write-only and are never returned.